To have members connect to a plugin automatically at Claude login, an admin needs help from someone who runs the connected app, because that person has to add the organization's issuer URL as a trusted issuer. The admin's own steps come before that: go to Organization settings > Connectors, open the connector, select Set up beside Managed authorization, and choose Claude-issued. Together these steps enable plugin auto-connect, which was in beta when Anthropic announced it on November 3, 2026.